Twenty-four tools, each carrying the prefix `notion-`, appear on one Claude marketplace listing. Two of the names end in "search", `notion-search` and `notion-memory-search`, and another is `notion-fetch`. The whole set belongs to the Notion connector, which the listing describes as connecting a Notion workspace to search, update and power workflows across tools.